`differential_expression`, called on a trained resolVI model, runs differential expression between two cell types in the spatial transcriptomics reference of the scvi-tools skill, part of the Bio-Research plugin in anthropics/knowledge-work-plugins. resolVI is a semi-supervised spatial model in `scvi.external`. The call takes the AnnData object, a `groupby` column and two group labels. In the example, the column is `resolvi_celltype`, which holds resolVI's predicted cell type labels, and `T_cell` and `Tumor` are example labels.

```python
de_results = model.differential_expression(
    adata,
    groupby="resolvi_celltype",
    group1="T_cell",
    group2="Tumor"
)

print(de_results.head(20))
```